**Q: My teammates run my notebook in all sorts of environments. Can I make it stop early with a clear message if their Claude Agent SDK is too old for dynamic workflows?**

Yes. Parse `claude_agent_sdk.__version__` into a tuple of integers and assert that it is at least `(0, 2, 90)`. Releases of the Python SDK from 0.2.90 onward bundle a Claude Code CLI that supports dynamic workflows (script-orchestrated subagent runs, which need Claude Code v2.1.154 or later).

```python
import re
import claude_agent_sdk

version_match = re.match(r"(\d+)\.(\d+)\.(\d+)", claude_agent_sdk.__version__)
sdk_version = tuple(int(g) for g in version_match.groups()) if version_match else (0, 0, 0)
assert sdk_version >= (0, 2, 90), (
    f"claude-agent-sdk {claude_agent_sdk.__version__} is too old for dynamic workflows"
)
```

A version string that doesn't match the pattern falls back to `(0, 0, 0)` and fails the assertion. When the check fails, re-run `%pip install -U "claude-agent-sdk>=0.2.90"` and then restart the notebook kernel.